**Signing in to MCP servers after an experimental method was dropped**

Normal OAuth sign-in in `/mcp` is how certain MCP servers authenticate from Claude Code 2.1.352 onward. These are the servers that had relied on an experimental method involving `claude mcp xaa`, `--xaa`, `oauth.xaa` and `xaaIdp`. Claude Code 2.1.352 took that method out; it was known by the name `CLAUDE_CODE_ENABLE_XAA`.